Kofi's MCP (Model Context Protocol) server reads data files by relative path and expects two environment variables. To test it, he wrote a wrapper shell script that changes directory, exports the variables, and then starts the server.

The MCP Inspector can do this itself for a stdio server. `--cwd <path>` sets the working directory of the server process, and `-e <KEY=VALUE>` sets an environment variable for it. The `-e` flag is repeatable, so Kofi passes it once per variable:

```bash
mcp-inspector --cwd /srv/reports -e LOG_LEVEL=debug -e REGION=eu node build/index.js
```

This command uses the web client, the launcher's default. The CLI and TUI clients define both flags as well, with the same meaning. In the CLI the target goes first, because it is read from the leading run of arguments that don't start with a dash.